A single API call made with the Anthropic SDK can produce several log lines or several timing measurements from the same hook. This happens when the SDK has retried automatically: an original attempt followed by two retries would trigger the hook three times. The cause is how SDK middleware is scoped. It runs per attempt, and each automatic retry goes through all registered middleware anew.